# Worked Example: Following One Case Through the legal-clinic Plugin

Consider a housing clinic using Claude for Law School Clinics, the `legal-clinic` plugin from Anthropic's claude-for-legal repository, on an eviction case.

**Drafting.** A student browsing the plugin's skills finds `form-generation`. That skill is deprecated and kept for reference only; it points to `/draft`, which produces a first draft of the eviction answer for student analysis and attorney review.

**Tuning a default.** Suppose the skill reports that its output used a default that should be tuned. The setting belongs in the clinic's practice profile, which improves with use and is stored here:

```
~/.claude/plugins/config/claude-for-legal/legal-clinic/CLAUDE.md
```

The professor can edit that file directly, re-run setup, or tell a skill to record a new position.

**Writing to the client.** The other deprecated skill, `plain-language-letters`, is likewise reference-only. It directs the student to `/client-letter` for routine correspondence and to `/status client` for a case summary addressed to the client.

**Keeping records.** The case's dates go in `deadlines.yaml`, the operational deadline ledger. Calls, emails, letters and in-person contacts go in the case's own communication log at `client-comms/[case-id]/log.md`.

**Ending the semester.** Students turn over each term, so the plugin keeps handoff memos in a per-semester folder, `handoffs/[YYYY-term]/`. This case gets its own memo there, `[case-id].md`, next to the other cases' memos and a `_summary.md`.